Read access alone doesn't cover AWS profiles that use SSO or assume a role when Claude Code runs `aws` with Bash sandboxing on. These profiles also need writable cache folders: `~/.aws/cli/cache`, which you create first, and for SSO also `~/.aws/sso/cache`. Granting that carries risk, as every sandboxed command becomes able to swap out the cached credentials or drop in a symlink that later causes `aws` to write a file beyond the sandbox. The folders are listed in the sandbox setting `filesystem.allowWrite`.